Troubleshooting a failed dynamic workflow run in Claude Managed Agents (beta) can take two places to look. The failing thread's stream is where trouble with a dependency (the model, an MCP server, credentials) is reported, as `session.error`. Such trouble ends the run only through a chain: it makes one of the run's threads fail, and the workflow lets that failure end the run. The end event then shows the same error type that broken workflow code produces, so it can't separate the two causes. That type is `program_error`.